A **Create Workspace** request in the Claude Admin API accepts the same `inference_data_privacy` settings as a bucket attach request, so a workspace can be created with a customer-owned Amazon S3 bucket already attached. The Java and PHP SDKs name the field `inferenceDataPrivacy`, and the C# and Go SDKs name it `InferenceDataPrivacy`. The new workspace uses Enterprise Frontier Safeguards (EFS, in beta) even if the organization has Legacy Zero Data Retention (ZDR). The attach still doesn't take effect right away.

```json
"inference_data_privacy": {
  "safeguards_storage": {
    "type": "external",
    "external_storage_id": "estrg_01SDCCSbTxrXDpWc1phhtcfK"
  },
  "human_review": {"type": "disabled"}
}
```